So that any questionable parts recommendation can be traced to its conversation, a farm-equipment dealer's developer has begun designing his own lookup table of answers, conversations, and staff. The dealer's agent runs on self-hosted Claude Managed Agents, where the dealer operates the server and database.

The server already keeps a record of each model reply, for 45 days by default, and the record remains even after the session is deleted. An administrator can use it to find the session and the people behind a reply.

The record has limits that he should check against his design. It holds no conversation content, so it can't show what was said in a deleted session. It holds IDs and, when single sign-on is in use, people's identifiers, which can be email addresses.